Bills and statements go to the ap-processor skill, and a web inquiry goes to the speed-to-lead skill, in a sample email digest that illustrates how Anthropic's Small Business plugin passes mail between skills. The invoice is staged with the owner's other bills, to be reviewed by saying "process my bills", and the statement joins the same payment run. The sample appears in the digest format reference of the inbox-manager skill and is built around an invented business named Okonkwo Mechanical.